Claude 4.6 and later models, Fable and Mythos among them, can screen web search results with code that they write and run, and that screening happens ahead of the context window. Accuracy improves, and tokens are used more efficiently. On the Claude API this works with `web_search_20260209`, `web_fetch_20260209` and subsequent versions of those server-side tools. The capability is called dynamic filtering.

```json
[
  { "type": "web_search_20260318", "name": "web_search" },
  { "type": "web_fetch_20260318", "name": "web_fetch" }
]
```